Three API paths, `/v1/environments`, `/v1/agents` and `/v1/sessions`, share one data-handling classification: none of them is eligible for HIPAA. They are the endpoints of Claude Managed Agents, Anthropic's beta product for running agents in sessions. No sub-feature of the product gets different treatment, so inspecting a session through the Console's session viewer falls under the same ineligibility as calling those endpoints.